**The `claude-apps-gateway` session under per-developer attribution**

`claude-apps-gateway` is the AWS session name that still shows up after a Claude apps gateway turns on per-developer sessions with `session_name` in an upstream's `assume_role` block. Two kinds of call land in it: token-counting calls, and the one-token request that the gateway sends when it can't count tokens. Developers' model requests, by contrast, are signed with sessions named by each developer's email or user ID. Per-developer sessions on Bedrock upstreams require Claude Code v2.1.281 or later on the gateway.